# MCP servers and connectors in Claude

The Model Context Protocol (MCP) is an open standard, and an MCP server is what a developer builds to give Claude access to a product or a body of data. Developers call it a server, while the people who use Claude see it as a connector. Both words refer to the same thing, viewed from different sides.

## The server's place in a plugin

In a Claude plugin, the MCP server is the piece that reaches the developer's product. The developer builds and hosts the server, and the plugin's `.mcp.json` file points at it. Skills do a separate job: any skills included in the plugin teach Claude how to use the server.

## Where the connection comes from

Claude connects to a remote MCP server from five apps:

- claude.ai
- Claude Desktop
- Claude mobile
- Cowork
- Claude Code

One connector infrastructure backs all five.

## What the server offers

A server can expose tools, prompts, and resources to Claude. Tool results may be text or image-based. Resources may hold text or binary content.

## How Claude's client relates to the specification

Claude's MCP client, the part of Claude that talks to the server, covers a subset of the MCP specification and not the whole of it. It also has a callback URL of its own and sets its own limits on size and timeouts. A feature's presence in the specification therefore doesn't guarantee that Claude supports it, so a developer plans the server against what Claude's client actually implements.